Reading or changing the data controls of a Google project goes through one endpoint, `/v1/organizations/providers/google/projects/{project_number}/data_controls`, where the project is named by its `project_number`. GET reads the controls and POST updates them, and both come back as `BetaGoogleManagedProjectDataControls`. The Anthropic Rust SDK provides the pair as `retrieve` and `update` on the beta path `client.beta().organization().providers().google().projects().data_controls()`.

```text
retrieve(DataControlRetrieveParams)  GET   -> BetaGoogleManagedProjectDataControls
update(DataControlUpdateParams)      POST  -> BetaGoogleManagedProjectDataControls
```